**How do I archive a project in Claude?**

It takes three steps:

1. Navigate to the project you want to archive.
2. Click the three dots ("..." button) in the upper right corner.
3. Confirm that you want to archive the project.

Afterwards, the project shows up at the bottom of your main projects list and in the archived projects tab at claude.ai/projects, with its conversations still accessible. Keep two things in mind. Archiving leaves members and sharing permissions untouched, so it won't revoke anyone's access. An archived project also can't be deleted until you unarchive it.